The FAQ draft for a podcast-guest research tool has a gap under the heading "What will Claude usage cost us?" Production companies will soon pay for that usage from their own Claude organizations, and the writer was about to paste in the rates that the tool's maker pays Anthropic.

Those would be the wrong numbers. The arrangement is Linked billing, a beta feature of Claude Platform OAuth. When the tool's back end marks a Claude API request as customer-paid, Anthropic charges the production company's Claude organization, and the price is that company's own rates. The maker's organization isn't billed for the request.

The FAQ answer can state that plainly and then point readers to the Linked Billing Beta Terms at https://www.anthropic.com/legal/linked-billing-terms, which set out how customers are charged.